A developer building a text-adventure game on Claude Fable 5.2 runs a setup test before measuring lost reasoning. It prints `NOT WIRED` and exits 1, and the developer is tempted to read "nothing dropped" as good news.

The test is `--self-test` in `drop_block_probe.py`, the probe for preserved thinking, which sends the `thinking-binding-controls-2026-08-01` beta. Preserved thinking means the Claude API runs a prefix check, matching each `thinking` block to the conversation before it. The self-test edits the first user message on purpose, so that replay is supposed to report a dropped block.

`NOT WIRED` with exit code 1 means the edited replay came back with no drop. The prefix check is not running for that request. The developer should stop there, because any break count gathered afterwards would be meaningless.